The GEO/SRA acquisition workflow of the nextflow-development skill, part of Anthropic's bio-research plugin, stops twice for a user decision. The first decision point follows the study summary, where the user confirms the genome and the nf-core pipeline. The second comes after samples are grouped by condition, such as treated versus control, and there the user selects which sample subset to download.